**Kubernetes NetworkPolicy and cloud firewalls don't see loopback**

A Kubernetes NetworkPolicy or a cloud firewall enforces its rules outside the browser's container, so loopback traffic inside the container (`localhost`, `127.0.0.1`) is invisible to it. When you run the beta browser toolset from Anthropic's Python or TypeScript SDK with only such rules, a page can reach anything listening on loopback. One such listener is a DevTools port, which shows a list of the browser's open tabs together with the address that controls each tab.